**Do I need to create and mount a special token for self-hosted Claude Managed Agents to use Vault's Kubernetes login? First time doing this.**

Only if the default path doesn't suit you. At each login to HashiCorp Vault, the server presents the service account token found at `secret_store.kubernetes.service_account_token_file`, which defaults to `/var/run/secrets/kubernetes.io/serviceaccount/token`.

What you must supply is `secret_store.kubernetes.role` (`CMA_SECRET_STORE__KUBERNETES__ROLE`), the Vault role that the server logs in as. Bind that role to the server's service account.

```yaml
secret_store:
  type: hashicorp_vault
  prefix: agents/
  address: https://vault.example.com
  kubernetes:
    role: cma-server
```

`secret_store.kubernetes.mount_path` says where Vault mounts the login method and defaults to `kubernetes`. Leave `token_file` and `approle` unset, since exactly one login method is allowed.